A postdoc in an immunology lab has been handed single-cell datasets produced on two very different sequencing platforms and wants to put them in one analysis. She works with Anthropic's bio-research plugin, published in the GitHub repository anthropics/knowledge-work-plugins, and wonders whether it has guidance for a mismatch this large.

It does. The plugin's scvi-tools skill includes a reference file, `batch_correction_sysvi.md`, found at `bio-research/skills/scvi-tools/references/batch_correction_sysvi.md`. The file covers system-level batch correction with sysVI, short for System Variational Inference, a method designed for integrating data across major technological or study differences. Her two platforms are such a technological difference. The reference compares sysVI with standard scVI scenario by scenario, lays out a four-step workflow in Python, and gives alternatives such as Harmony plus scVI. The plugin can be used with Cowork or installed directly in Claude Code.